**Q: Example Co's user profile just went active for Enterprise Frontier Safeguards. What do I create on the AWS side, and what should I write down afterward?**

Create an Amazon Bedrock project for that end customer alone. Enterprise Frontier Safeguards (EFS) isolates each end customer in their own project in your AWS account:

```bash
aws bedrock create-project \
  --name example-co \
  --data-retention mode=aws_review \
  --region us-east-1
```

Save two values from the response, the project's ID (`PROJECT_ID`) and its ARN. The ID goes into the command that gets the project's application token, and the ARN goes into the request that links the project to the user profile. Both the project and the profile stay with Example Co. Never reuse either one for another end customer.